Every time she rewords the instructions for her recipe-summary tool, a product analyst reads a few answers and guesses whether they improved. She wants a measured result in place of a hunch. The Prompt evaluation module in the Claude Academy course "Claude with Google Cloud's Vertex AI" addresses this; "eval" in its lesson titles is short for evaluation. After an opening lesson named Prompt evaluation, it presents A typical eval workflow, then Generating test datasets, then Running the eval. Two lessons deal with scoring: Model based grading and Code based grading. She finds the module second in the course, directly after Accessing Claude with the API, and it closes with a quiz on prompt evaluation.